The `include_inherited` query parameter of the Claude API's beta List Workspace Rate Limits endpoint (`GET /v1/organizations/workspaces/{workspace_id}/rate_limits`) is an optional boolean whose default is `false`. With that default, the endpoint returns only the rate-limit groups and limiter types that have a workspace-level override, meaning a value stored for the workspace itself. Limits that the workspace simply inherits from its organization are not in the default response.